Writing "upgrade everything to 5.6" in a Claude migration plan would match only some of the available guides. Version 5.6 is the target for Claude Opus and Claude Sonnet. A move to the latest Haiku model means Claude Haiku 5.5, while Fable and Mythos mean Claude Fable 5.2 and Claude Mythos 5.2. These are the versions named in the titles of the Claude Platform migration guides.